Fatima's extension talks to a rendering service at her animation studio. It must upload a thumbnail image, wait several minutes for an answer, inspect redirects itself, and show progress as the reply trickles in.

Claude Code 2.1.333 added what she needs to the HTTP calls available to mods, the plugin code that extends Claude Code. `$.http.stream` reads a response body as it arrives, which serves the progress display.

`$.http.fetch` gained three things in the same release:

- `{ base64 }` request bodies, for her thumbnail
- `timeoutMs`, which goes up to ten minutes
- `redirect: "manual"`, for handling redirects herself

The ceiling on `timeoutMs` matters for planning: a `$.http.fetch` timeout can be set no higher than ten minutes.